# Questions about keys and modifiers in computer use

These answers concern `computer_toolset_20260801`, the Claude API toolset whose member tools let Claude request mouse and keyboard actions that your application performs.

**How is a ctrl+shift click expressed?**
Through the click's optional `text` parameter, as in `{"coordinate": [500, 300], "text": "ctrl+shift"}`. The modifiers are `shift`, `ctrl`, `alt`, and `super`, which means the Command or Windows key, and `+` joins them. The same inputs serve `left_click`, `right_click`, `middle_click`, `double_click`, and `triple_click`. Leaving out `coordinate` clicks wherever the cursor already is.

**Can scrolling use modifiers?**
Yes, `scroll` accepts an optional `text` as well. Its other inputs are `scroll_direction`, one of `"up"`, `"down"`, `"left"`, or `"right"`; `scroll_amount`, the number of scroll-wheel clicks; and an optional `coordinate` that overrides the current cursor position.

**How long do those modifiers stay pressed?**
Only for that one click or scroll. A timed press is the job of `hold_key`, which keeps the key or combination in `text` down for `duration` seconds, 300 at most.

**What separates `key` from `type`?**
An input of `{"text": "Return"}` makes `key` press the Return key, whereas `type` would enter the string literally at the keyboard focus. Combinations such as `"ctrl+s"` and `"alt+Tab"` belong to `key`, which also takes `repeat`: optional, 1 by default, and limited to the range 1 to 100.

**Is there a way to pause without pressing anything?**
The `wait` member delays the next action for `duration` seconds, for example while an application loads. Its ceiling is also 300 seconds.